Reviewing his test results, a plugin author notices that Claude called the `Agent` tool in a case where he thought he had ruled it out. He had left `Agent` out of the case's `allowed_tools` field and assumed that was enough.

In Claude Code's `claude plugin eval`, which runs a plugin against test cases and grades the outcome, leaving `Agent` out of `allowed_tools` does not stop Claude from calling it. The tool has to be removed explicitly, which requires Claude Code v2.1.299 or later. If only that one case should lose the tool, he lists `Agent` in the case's `disallowed_tools` field. If no case should have it, he passes the exact name on the command line, after the target:

```bash
claude plugin eval . --disallow-tools Agent
```